To let Claude send email only to recipients a user has approved, a Go program using the Claude API's beta tool runner tests the recipient before calling its own `sendEmail` function. `SendEmailInput` carries the recipient in `To`, and `approved` is the application's check.

```go
type SendEmailInput struct {
    To string `json:"to" jsonschema:"required"`
}

handler := func(ctx context.Context, input SendEmailInput) (anthropic.BetaToolResultBlockParamContentUnion, error) {
    if !approved(input.To) {
        return anthropic.BetaToolResultBlockParamContentUnion{}, fmt.Errorf("denied by the user: %s", input.To)
    }
    if err := sendEmail(input.To); err != nil {
        return anthropic.BetaToolResultBlockParamContentUnion{}, err
    }
    return anthropic.BetaToolResultBlockParamContentUnion{
        OfText: &anthropic.BetaTextBlockParam{Text: "sent to " + input.To},
    }, nil
}

tool, err := toolrunner.NewBetaToolFromJSONSchema("send_email", "Send an email", handler)
```

The handler becomes a tool through `toolrunner.NewBetaToolFromJSONSchema`.